**Q: I look after developer tooling at our company. Can Claude Code greet people with a message from us when it launches, maybe a few rotating ones?**

Use the `companyAnnouncements` setting, which shows your organization's announcements at Claude Code startup. It takes an array of strings and can go in any settings file: user, project, local, or managed. It is unset by default, so no announcement appears until you add one.

```json
{
  "companyAnnouncements": [
    "Welcome to Acme Corp! Review our code guidelines at docs.example.com"
  ]
}
```

Several entries are allowed, but they don't rotate in order. With more than one string in the array, users can see a different entry, chosen at random, at each launch after their first.